When a call to the Claude Admin API's Get Project Tags endpoint (a beta for eligible Claude Enterprise organizations) fails, the cause may be one of the general HTTP errors or one of two named codes. The named code is found in the response body at `error.details.error_code`. With HTTP 403 it can be `sandbox_egress_restricted`, and with HTTP 400 it can be `cmek_key_disabled`.